`pending_configuration`, `available`, `active`, and `draining` are the `status.type` values of an External Storage, the Admin API's record of a customer-owned bucket in Enterprise Frontier Safeguards (EFS, beta). Each has a matching label under **Storage destinations** in the Claude Console:

- `pending_configuration`: Needs setup. Registered but not activated yet.
- `available`: Ready. Activated, with no workspace using it.
- `active`: Active. One or more workspaces are set to use it.
- `draining`: Draining. Unused now, but used by at least one workspace earlier. Keep the bucket and Anthropic's access to it.